An operations analyst wants to notice when a tunnel's secret has been replaced. His workaround keeps an old copy of the secret in a file and compares it with the latest one, which means holding a credential just for comparison.

The Claude API's Tunnels API gives him a better value to compare. `POST /v1/tunnels/{tunnel_id}/reveal_token` returns a `BetaTunnelToken` object whose `id` string is a stable identifier for the current token value. The `id` stays put while the connector token is unchanged, and it changes when the token is rotated. He can record the `id` and check it against later responses; a different `id` signals a rotation.

Each response also contains the credential in `tunnel_token`. The Tunnels API is in research preview, requires the `anthropic-beta: mcp-tunnels-2026-06-22` header, and may change without a deprecation period.